**Q: Is deleting a message a legitimate way to clear `` `tool_result` blocks must come before other content ``, or a hack? Claude Messages API, async tools. The culprit is a standalone timestamp note.**

It's a legitimate fix in that situation. When the offending content occupies its own `user` message immediately ahead of a late result (a `tool_result` for an async call that earlier received a running result), you have two valid options: drop the content, or place it after the results. The note causes the 400 in the first place because the API merges consecutive `user` messages, putting it in front of the result.

Choose according to whether you want the timestamp in the conversation. Remove it if it is disposable. If Claude should see it, position it after the `tool_result` blocks.